Nothing in the request mentions thinking, the model ID has moved from `claude-sonnet-4-6` to `claude-sonnet-5-6`, and the Messages API accepts the call. Even so, the behavior has changed: Claude Sonnet 5.6 thinks on a request that Claude Sonnet 4.6 answered without thinking. Code migrated from Claude Sonnet 4.5, Claude Sonnet 4 or Claude Haiku 4.5 meets the same silent shift. The cause is the omitted `thinking` field, which means no thinking on those four older models and thinking on Claude Sonnet 5.6, with no error raised.